**I'm new to the Claude API and just want to see how many tokens my organization has used since September 1. What's the smallest request that works?**

Call the beta Get Token Usage By Dimension endpoint with only the `starting_at` query parameter:

```bash
curl -G https://api.anthropic.com/v1/organizations/analytics/usage \
    -H 'anthropic-version: 2026-10-21' \
    -H 'anthropic-beta: analytics-usage-cost-2026-08-24' \
    -H "Authorization: Bearer $ANTHROPIC_API_KEY" \
    -d 'starting_at=2026-09-01T00:00:00Z'
```

The key needs the `read:analytics` scope, or it must be an Admin API key. `starting_at` is an inclusive, timezone-aware RFC 3339 timestamp, no earlier than 2026-01-01T00:00:00Z and, on the first page, on a UTC day no more than 456 days before the current UTC day. With no `group_by[]` and no `time_bucket_width`, one row aggregates the whole range. Organizations with HIPAA readiness enabled get a 400 error instead.